After moving a warehouse-operations assistant from an older Claude model to a current one, a developer notices that the replies read differently. They are shorter, the status notes are matter-of-fact, and the long recap that shift managers used to skim is sometimes gone. She suspects a broken prompt.

The change matches the communication style of Claude's latest models, covered in Anthropic's prompting guidance for current models such as Claude 4.6 and later. Compared with previous models, they are more concise and natural in three ways. They are more direct and grounded, giving fact-based progress reports rather than self-celebratory updates. They are more conversational: slightly more fluent and colloquial, less machine-like. They are also less verbose and might skip detailed summaries for efficiency unless prompted otherwise.

If the managers need the recap, she should request it in the prompt. Some models depart from these defaults, so her model's own prompting guide is worth checking.